**Cards in Claude**

Cards are ready-made answers that Claude gives for everyday requests. Examples include the weather, a recipe with a step-by-step cooking mode, places on a map, and a draft that can be sent from the user's email. Apps that a user connects to Claude can supply cards too. Cards are one of the forms a Claude response can take, alongside plain text, inline visuals, artifacts and files.